Getting every vendor bill to the right account, class and job takes consistent rules about which evidence to trust and when to ask the owner. Anthropic's small-business plugin writes those rules down for Claude in a reference file titled "Coding Rules." That file, `coding_rules.md`, belongs to the plugin's ap-processor skill and is published on GitHub in the anthropics/knowledge-work-plugins repository.